**Q: Is there some way for my MCP implementation to say "I don't recognize this version of the extension" rather than trying to parse data it may not understand?**

Yes, when the extension's `revision` setting is present. Under SEP-3392 (Extension Lifecycle, created 2026-09-25), that setting lets a Model Context Protocol peer refuse an extension revision it does not know. It matters for Experimental and Beta extensions, which may make breaking changes under a single identifier. Two implementations built against different revisions could otherwise negotiate the extension and misparse what the other sends. The setting is not always present, so do not treat it as your only protection: implementations MUST validate extension data, as SEP-2133 requires.